**Worked example: matching a recruiter's requests to Breezy HR MCP tools**

Suppose a recruiter uses Breezy HR MCP, whose server gives Claude a direct connection to the recruiter's Breezy Hire instance for viewing and working with position and candidate data. The recruiter writes requests in natural language. The steps below pair each request with the listed tool, or named operation, whose name corresponds to it.

1. "Set up a new position." Among the five tools that add records, the one named for positions is `add_position`.
2. "Add this applicant." Two names fit this request: `add_candidate` and, where a resume is the starting point, `add_candidate_by_resume`.
3. "Add a document and a scorecard for her." The remaining two adding tools are `add_candidate_document` and `add_candidate_scorecard`.
4. "Show me this candidate with her resume and documents." The matching retrieval tools are `get_candidate`, `get_candidate_resume` and `get_candidate_documents`.
5. "What assessments, questionnaires and background checks does she have?" These correspond to `get_candidate_assessments`, `get_candidate_questionnaires` and `get_candidate_background_checks`.
6. "Bring up the conversation and the stream for this candidate." The names here are `get_candidate_conversation` and `get_candidate_stream`.

Three candidate retrieval tools were not used above: `get_candidate_custom_attributes`, `get_candidate_custom_fields` and `get_candidate_meta`. With them, the candidate retrieval group numbers eleven.

Viewing candidate and position data is only part of what the integration handles through natural language. The same recruiter can also use it to email candidates and to analyze hiring pipelines and workflows.